The caller check on a Claude Managed Agents workload authorization grant (a short-lived agent JWT, in beta) applies the customer's policy to the specific agent. If you check only the issuer, every agent in the customer's organization can get access. You can narrow access by the `workspace` or `agent_id` claim. Identify an agent by the combination of `iss` and `sub`, and don't use `nickname` for authorization.